Nonprofits based in low- and middle-income countries get the largest price reductions that Anthropic offers on Claude's plans for nonprofit organizations. Other nonprofits also pay nonprofit rates, with smaller discounts. The rates apply to both the Team plan and the Enterprise plan, which are built for collaboration, and they come through the Claude for Nonprofits offering.